Marcus wrote a Dart class that fetches weather forecasts from an outside web service and saves them to a database. He wants to unit test the class's own logic without calling the real service or setting up a real database for each run.

What he needs are mock objects, which are stand-ins for the external dependencies of a class. The Dart and Flutter plugin for Claude provides the dart-generate-test-mocks skill for this. It defines and generates mock objects for external dependencies using two tools, `package:mockito` and `build_runner`. The skill is meant for unit testing classes that depend on complex external services like APIs or databases. Marcus's class depends on one of each, so both the forecast API and the database are candidates for mocks. Dart and Flutter is the official Claude plugin for these technologies.